Two sessions of the same agent can each start in a fresh Linux container of their own, with widely used languages, databases, and utilities ready and no server for you to run. If the agent needs a package that isn't preinstalled, you pick it as an extra, and you also decide the network rules. In Claude Managed Agents (beta), this Anthropic-managed setup is the cloud environment.